**Sixteen read APIs for Zoom mailboxes**

Sixteen APIs make up read access to mail in Zoom's classic OAuth scopes. Twelve come as list-and-get pairs over six kinds of object: emails, threads, drafts, labels, filters and delegates. Four stand alone, returning an email's attachment, the mailbox profile, the vacation response setting and the mailbox's event history. The Zoom plugin's `classic-scopes.md` attaches this identical set to `mail:read`, for the user's own mailbox, and to `mail:read:admin`, for all mailboxes under the account.